An engineering-led startup keeps its wiki in Confluence and its notes in Notion, and those are the two tools Oskar, the product marketer, has connected. He asks whether that is enough to find the company's brand documents.

It is enough to run `/brand-voice:discover-brand`, the discovery command in Tribe AI's Brand Voice plugin for Claude Cowork, though with a caution. The command counts Google Drive, Microsoft 365 and Box as primary file storage platforms. When none of the three is connected, it tells Claude to warn:

"None of your primary file storage platforms are connected. Brand documents frequently live on these. Discovery will proceed but results may have significant gaps."

The search is not blocked. Oskar can accept the possible gaps, or connect Google Drive, Microsoft 365 or Box first.